Aisha's analytics agent builds requests containing deeply nested structures with thousands of tiny entries. One request fails with HTTP 400. She shortens all the field names to slim it down, and it fails again.

The Claude API's Messages API (`POST /v1/messages`) returned `request_json_values_limit_exceeded` in `error.details.error_code`: the request body holds more JSON values than the limit. Every string, number, boolean, null, array and object counts, at any depth. Object keys do not count, which is why renaming fields changed nothing.

This `messages` array, for example, holds four values: the array, the object and two strings.

```json
[{"role": "user", "content": "Hello, Claude"}]
```

The keys `role` and `content` add nothing to that total. Aisha has to send a request with fewer values.